`PARTIAL` is a status that a subagent read can return in the estate-and-tax-brief skill of Anthropic's Claude for Financial Advisors plugin. Claude is told to use it as far as it goes and never re-dispatch it. Fields the read filled enter the brief as returned, and each field it did not fill carries a "— pending [system]" marker with the reason the read gives. A read stops at `PARTIAL` in only two situations: going on would take a write, which no read in the skill makes, or every call it made returned an error, which a second read would only meet again.